A solar installer wants his sales staff to have a small tool on their shared page where they can enter figures and see an estimate change. A static table will not do, and he does not write web code.

His team works in ActVox, and the ActVox plugin for Claude has a skill for this, called `actvox-html-page`. It is meant for when a user wants an interactive chart, calculator, dashboard, comparison or other HTML block on an ActVox page. A calculator is exactly what the installer is describing. The skill builds one self-contained `interactive_html` block, which means the whole tool sits in a single block on the page. It then checks that the block renders. The installer tells Claude what the calculator should do and which ActVox page should hold it.